Having decided which Google account may sign in, the developer of a ferry operator's timetable assistant on Cloud Run still has blanks to fill: which Anthropic identity it maps to, which workspace, what scope and what token lifetime.

All of these sit in the federation rule of Workload Identity Federation (WIF), the mechanism that trades a Google identity token for a Claude API access token. Next to the `match` block that checks the token's audience and claims, Anthropic's example rule for Google Cloud sets these fields:

```json
"name": "gcp-inference-worker",
"issuer_id": "fdis_...",
"target": {
  "type": "service_account",
  "service_account_id": "svac_..."
},
"workspace_id": "wrkspc_...",
"oauth_scope": "workspace:developer",
"token_lifetime_seconds": 600
```

The developer swaps in the real IDs of the federation issuer (`fdis_...`), the Anthropic service account (`svac_...`) and the workspace (`wrkspc_...`). The same values work in the Claude Console's **Connect workload** wizard and in the Admin API.